# Test plan for a custom transparency log client

These cases exercise edge behavior in a client for the Access Transparency transparency log, which is in beta and read through the Compliance API. "Latest size" means the tree size in the newest signed checkpoint.

**Consistency proofs** (`GET /v1/compliance/transparency_log/consistency`)

| Input | Expected outcome |
| --- | --- |
| `from=1` on a non-empty log | A proof, since 1 is the lowest accepted value |
| `from` equal to the latest size | The empty proof |
| `from` above the latest size | `400` |
| `from` below 1 | `400` |
| Saved checkpoint of size 0 | No request; the client takes the latest checkpoint, as all logs extend the empty one |

`from` is a required integer. Include one run with the optional `organization_id` string.

**Hash tiles and entry bundles.** Run each case on both resource types, because their addressing and errors are identical.

| Input | Expected outcome |
| --- | --- |
| Malformed `level`, `index`, or partial-tile width | `400` |
| Position past the current tree size | `404` |
| Large-tree index | Path written in the tlog-tiles form, such as `x001/234` |
| Partial tile (`.p/{width}`) | Served with `Cache-Control: private, no-store`; the client does not store it |
| `404` on a partial form after the tile filled | Client fetches the full tile |

The last fallback belongs to the client under tlog-tiles. Standard clients implement it, so the test matters most for hand-written code.

**Activity Feed parsing.** Supply one event with `transparency_log_leaf_index` missing and one with it set to `null`. The feed uses the missing form for events with no leaf, and the client should classify both alike.